Tomás is designing an agent that grades practice essays for a tutoring service. He knows the history will need condensing during long runs, but he has no idea where to begin and is tempted to pick a token number at random.

For SDK-based automatic context compaction, the first step recommended by the November 24, 2025 Claude Cookbook tutorial is to identify natural compaction points: places such as the end of each processed item or the completion of each phase. In his workflow, a finished essay is one, because only its grade and status need carrying forward.

Those boundaries guide the threshold for `compaction_control` (Anthropic Python SDK 0.74.1 or later), which swaps the history for a summary once usage exceeds it. Clear per-item boundaries justify starting at 5k-10k tokens. If he uses Opus 4.6, server-side compaction is recommended instead.